A high school teacher has made an interactive quiz as a Claude artifact, meaning something built in Claude, and wants two colleagues to point out the questions that read badly. Describing the location of each problem in an email would be slow. The dot. plugin from the Claude marketplace offers another route. According to its listing, the teacher says to Claude:

```
add dot. feedback to my artifact
```

Claude then creates a shareable review link. Anyone who has that link can click anywhere on the page and leave a pinned comment there. A colleague who finds question four confusing can click on question four and write the remark at that spot, so the teacher sees both the comment and the place it refers to.